Complaint plausibility checks, discovery planning, preparation for a motion for summary judgment (MSJ) and order-of-proof outlines call for a civil element chart, in which each element of a cause of action or affirmative defense is set against the evidence. Patent contentions, inter partes review (IPR) petitions and responses, and freedom-to-operate (FTO) charts call for a patent claim chart, an element-by-element mapping of claim limitations. Both come from one skill, `/claim-chart` in Anthropic's claude-for-legal repository, whose opening question to the user is which kind is wanted.